**Knowing when the reply begins and ends**

Dario's bike-shop chat widget shows Claude's answers piece by piece. He wants a "writing" indicator to switch on when a reply starts and off when it finishes. His current trick is a timer that guesses the end after a few quiet seconds, and it often guesses wrong.

A Claude API stream, which is a response delivered as a series of events, already carries these signals in three message-level events. MessageStart says that a new message is being sent. MessageDelta says that the current message is complete. MessageStop marks the end of information about the current message, and it comes after MessageDelta.

Dario can turn the indicator on at MessageStart and drop the timer in favor of the two closing events. In the Claude Python SDK, he receives the events by passing `stream=True` to `client.messages.create` and iterating over the result.